Logging out and back in won't take you to a different workspace in the `ant` CLI for the Claude API. After `ant auth logout`, the credentials are gone, but the organization and workspace chosen earlier are still recorded and apply to the next sign-in. To switch, either edit those settings and sign in once more, or start fresh under another name with `ant auth login --profile work`, which creates `work` when it is missing. What remembers these settings is the profile, under which every sign-in is stored.